**Q: Why did League pick Claude?**

Dan Galperin, CEO and Co-founder of the healthcare software company League, gave Anthropic two main reasons: breadth and connectivity. He said that what Anthropic has built covers the whole arc of the work in healthcare tech, end to end and in one place: research, brainstorming, execution, validation, design, security and more. It also connects, using MCP, to the dozens of other tools that League already uses every day.

Galperin described the result for his staff this way: "Our engineers, and everyone else, spend their time on harder problems now because we trust Claude with the execution." He added that this has taken League further and faster than it expected.